**400 `user_profile_required` in Claude Platform linked billing**

`user_profile_required` is an error code that the Claude API returns with HTTP status 400 in linked billing, the beta feature that lets your app bill requests to a customer's Claude organization. It means that the request set `bill_to: "user_profile"` in `billing_policy` but left out the `anthropic-user-profile-id` header. To fix it, put the customer's user profile ID in that header and send the request again. The header isn't needed on a request that is made with a customer's access token.